**The `Authorization` header on List Events (Claude API)**

`Authorization: Bearer $ANTHROPIC_API_KEY` is the header that carries the credential in the documented List Events request on the Claude API at `api.anthropic.com`. List Events (`GET /v1/sessions/{session_id}/events`) is the Claude Managed Agents beta endpoint that returns a session's events. The header value is the word `Bearer` followed by the API key:

```bash
-H "Authorization: Bearer $ANTHROPIC_API_KEY"
```

Claude Platform on AWS and Google Cloud (Anthropic managed) authenticate the same operation with different credentials.